**`fallbacks` is not a valid part of a batched request**

`fallbacks` is the Claude API's opt-in, beta, server-side parameter for refusals: when a model such as `claude-fable-5-2` declines on policy grounds, the API runs the same request on a fallback model within the same call. Including it by default is recommended in `claude-fable-5-2` code, with an exception for batch work. The Batches API does not ignore the parameter; it rejects it. Any request bound for a batch has to be built without `fallbacks`.